Entering the 2025 Claude 4 Invite Sweepstakes meant accepting its Official Rules and agreeing that Anthropic's decisions were final in all matters. Entrants also waived their right to, and held Anthropic harmless from, any claim, liability, loss, damage or expense arising from participation or from the acceptance, use or misuse of any prize. Some jurisdictions do not allow liability for incidental or consequential damages to be limited or excluded, so that limitation may not apply to every entrant.